**Stored names and the requests that don't refresh them**

Stored names are a Claude Tag Bundle's record of what each repository was called when the list holding it last changed. They influence whether the Claude Tag API (beta, Claude Enterprise organizations only) accepts a former name, meaning one that has changed on GitHub. A request that changes nothing doesn't update them. Neither does a request that only removes entries, if the organization stores data outside the US or if it uses, might use, or couldn't be checked for a customer-managed encryption key (CMEK).